The class booking bot at a chain of gyms is locked to running Claude Opus 5 with thinking disabled. Occasionally a booking call appears as text in the chat and never executes, and at other times internal markup shows in a reply. The developer would rather not maintain a separate patch for each problem.

One combined instruction mitigates both artifacts:

```text
When you use a tool, you may say a brief sentence first. If no tool can express what the user asked for, say so instead of guessing. Do not include internal or system XML tags in your response.
```

It gives Claude Opus 5 explicit permission to speak before a tool call, an alternative to forcing a call when no tool fits, and a general rule against internal tags. This approach is meant for integrations that must keep thinking off. Otherwise, the primary mitigation is thinking enabled at a lower effort level.